**I keep seeing the name Spark.E next to StudyFetch. Is that their tutor, and does it only work in English?**

Yes, it is the tutor, and no, it is not limited to English. Spark.E is the AI tutor on StudyFetch's learning platform, and Claude powers it. According to Anthropic's case study on StudyFetch, Spark.E provides tutoring support 24/7 in over 20 languages. It can analyze lectures and generate study materials. Students can also put questions to it about their course material in natural language, and the explanations are tailored to individual learning styles.